**Finding causes with Claude for Manufacturing**

Two of the processes in Claude for Manufacturing, Anthropic's plugin for manufacturers, deal with something that has gone wrong: a failed inspection and a machine breakdown. In both, Claude gathers evidence and ranks the likely causes, and a person makes the judgment.

When an inspection fails, a quality engineer can have Claude document the failure and check past reports for the same problem. Claude then ranks the likely causes and drafts the corrective action report. The plugin's connector to Microsoft 365 helps assemble the material, because it lets Claude find procedures, supplier emails and exported reports in shared folders and inboxes.

A breakdown draws on different evidence. The technician can have Claude read the sensor exports, repair notes, photos and manual. The result is a ranked set of likely causes, which the technician checks before deciding on next steps.

This division of labor comes from the plugin's design. Its skills, the parts that run these processes, are built to end with a user's review before work reaches a customer or supplier. The quality engineer verifies the fix for the corrective action report, in the same way that an estimator checks and releases a quote. To support the review, Claude can link figures and claims to the data and documents behind them.

Diagnosis stops short of control, because Claude for Manufacturing does not operate equipment. For that, Anthropic said on November 12, 2026 that it was developing the Model Hardware Standard. This research preview gives programmable equipment a standard way to describe its measurements, settings and safety limits.